# Briefing: The Zoom Plugin's Apps SDK Reference

**What it is.** The GitHub repository anthropics/knowledge-work-plugins holds a partner-built Claude plugin for Zoom, aimed at planning, building and debugging Zoom integrations. Its zoom-apps-sdk skill contains `references/apis.md`, a category-by-category list of `@zoom/appssdk` methods. Categories include Initialization, Context, Authorization, Meeting Action, UI, Media, Communication and Layers APIs. This briefing covers three of them.

**Meeting Action.** Five methods handle sharing and invitations. Four are called without arguments: `shareApp()`, `sendAppInvitationToAllParticipants()`, `sendAppInvitationToMeetingOwner()` and `showAppInvitationDialog()`. The fifth, `sendAppInvitation`, names its recipients in a `participantUUIDs` array and is shown with `action: 'open'`.

**Media, camera and video side.** `listCameras()` resolves to `{ cameras }`. A virtual background is set by passing base64 data as `imageData` to `setVirtualBackground` and taken off with `removeVirtualBackground()`. Mirroring is switched on through `setVideoMirrorEffect({ mirrorMyVideo: true })`.

**Layers drawing.** Position, size and layer are given the same way in each drawing call, through `x`, `y`, `width`, `height` and `zIndex`. `drawParticipant` adds a `participantUUID`, `drawWebView` adds a `webviewId`, and `drawImage` adds `imageData`. Clearing methods include `clearParticipant({ participantUUID })` and `clearImage({ imageId })`.

**Names shared across categories.** `imageData` appears in both Media and Layers, with different example values:

```javascript
await zoomSdk.setVirtualBackground({ imageData: 'base64-data' });
await zoomSdk.drawImage({ imageData: canvas.toDataURL(), x: 0, y: 0, width: 1280, height: 720, zIndex: 0 });
```

Participant identifiers differ by one letter: invitations use the plural `participantUUIDs`, while `drawParticipant` and `clearParticipant` use the singular `participantUUID`.